# Worked example: replacing a morning scroll with a Claude Tag rollup

Priya leads a project whose Slack channel includes Claude. She notices that she begins each workday by re-reading the channel to learn where things stand. Since the need returns every morning, she schedules a daily Claude Tag recap rather than requesting a fresh one each day. Setting it up takes one message, and the rollup then posts before she starts work.

She pastes this into the channel as a normal Slack message:

```text
@Claude every weekday at 9am, post a summary of open threads in this channel and anything that looks like it's waiting on someone.
```

Like other catch-up prompts, this one works in any channel that Claude is in. For a catch-up prompt, Claude reads the channel or thread history, posts progress in the thread, and puts the recap there as well.

Each part of Priya's message has a job. "Every weekday at 9am" sets the schedule. "Open threads in this channel" sets the scope. The phrase "waiting on someone" changes what the rollup emphasizes: it brings up actions that people need to take, so the post is more than a retelling of yesterday.

Some weeks later the project ends and Priya no longer needs the rollup. The daily recap is standing work, which is the scheduled work that Claude Tag carries out over time, so she can list what is scheduled and cancel it.